**Checking the environment name before deploying**

So that a Claude Code plugin command deploys only to `dev`, `staging` or `prod`, it can test its first argument, `$1`, before acting, and echo "INVALID" for any other value:

```markdown
Validate: !`echo "$1" | grep -E "^(dev|staging|prod)$" || echo "INVALID"`
Deploy to $1 environment (if valid)
```

The bare instruction "Deploy to $1 environment", with no such test, is marked as risky. Plugin-dev's command-development skill, in the anthropics/claude-plugins-official repository, uses this contrast to illustrate the mistake of not validating inputs.